**Q: I've used `continue: false` in other Claude Code hooks. Can a MessageDisplay hook use it to stop a response I don't like, or rewrite the response before it's saved?**

It can do neither. MessageDisplay, the event that fires while assistant text streams to the screen, has no decision control. A hook on this event can't block the message, and it can't change what is stored in the transcript or what is sent to Claude.

From the hook's JSON output, Claude Code acts on `displayContent`, the text shown in place of the incoming `delta`. It discards `systemMessage` and `continue`, so returning either one has no effect on this event. MessageDisplay suits presentation work, such as stripping markdown or transforming the text that an Agent SDK application shows its users.